**How Claude's marks fade, and what builders take on**

Supported Claude models place machine-readable marks in their output, and the two kinds of mark are lost in different ways because they live in different places.

The text watermark is woven imperceptibly into the generated text. It goes wherever the words are copied and pasted, so its weak point is change to the words. A Claude draft that someone paraphrases, translates, edits heavily or blends into other writing may no longer hold a detectable watermark, although the mark may persist through some editing. Length matters too: when a passage is very short, there is too little text to give a reliable signal.

The Content Credential is signed provenance metadata, built on the C2PA open standard, that Claude attaches to supported file types such as PNG and JPEG. Its weak point is handling of the file. Converting the format, re-saving, taking a screenshot or stripping the metadata by other means can leave a Claude-generated file with no detectable mark.

These marks come from Anthropic's commitments under the Code of Practice on Transparency of AI-Generated Content, which it signed under Article 50(2) of the EU AI Act. Anyone who deploys Claude inside their own product should make an independent assessment of what Article 50 requires of their products and services. Anthropic aims to support those builders in meeting their own transparency obligations, in line with its commitments under the Code, and says that technical guidance on how it marks and detects content will be shared as it becomes available.